**Failed requests, running subagents and hidden notices**

After a request fails in Claude Code, the empty prompt carries a hint about what to do next. When a user is in a subagent's view and the Esc key would halt it, the footer says `esc to stop`. Startup notices that were hidden can be brought up with the Ctrl+O shortcut. Anthropic added all three of these in Claude Code 2.1.326.